**Q: I assumed the Trustfull connector for Claude has a single all-purpose scoring tool. Is that how it's set up?**

No, scoring is split across three tools, and the connector provides five tools in total. Trustfull is a fraud intelligence platform that uses signals from phone numbers, email addresses and IP addresses, and its Claude marketplace listing names these tools:

```
get_product_fields_catalog
get_reason_codes_catalog
score_email
score_ip
score_phone
```

The names of the three scoring tools, `score_email`, `score_ip` and `score_phone`, match the three identifier types that Trustfull works with. The remaining two, `get_product_fields_catalog` and `get_reason_codes_catalog`, are named for catalogs of product fields and of reason codes.